**`ComputerHoldKeyInput` fields**

`ComputerHoldKeyInput` is the input object for the `hold_key` action of the `computer` toolset in the Claude Messages API. It has two fields. `text` is a string naming the key or key combination to hold. `duration` is a number giving how long to hold it, measured in seconds, and it has a maximum of 300. The following input holds the Right key for five seconds:

```json
{ "text": "Right", "duration": 5 }
```